**Q: Review prep with Zocks Advisor Intelligence: annual only, or does it handle six-month reviews too? And how far back does it look?**

It handles both. The `household-review-pack` skill in the Zocks Advisor Intelligence plugin for Claude prepares either an annual or a semi-annual household review, drawing on the last 12 to 24 months. The pack compares the household's goals then with its goals now. It also sets out what changed in the household's finances and in its life, the decisions that were taken, and the commitments that were made. An advisor must have the Zocks MCP connection for any of this, since the skill refuses to run without it.